**Q: I've run registration for years, and tagging each new sign-up is the tedious part. I take it the RSVPify connector for Claude still leaves that to be done by hand?**

No. Automating manual actions is a listed use of the RSVPify connector, and the example prompt on RSVPify's Claude marketplace listing is about exactly this work:

"For every new registrant, tag them by company from their email domain, tag anyone whose title contains CEO, CFO, or Founder as C-Suite, tag dietary restrictions from the intake question, and flag anyone from our top 20 accounts as VIP."

The prompt sets four rules for each new registrant: a company tag taken from the email domain, a C-Suite tag based on job title, dietary tags drawn from the intake question, and a VIP flag for people from top accounts.